# Troubleshooting: an email arrived about Anthropic Interviewer findings

**Situation.** You took part in Anthropic Interviewer, the research survey tool on Claude Free, Pro and Max, and later received an email from Anthropic about research results.

**Is a follow-up email expected?** Under the terms for sessions completed on or after March 23, 2026, yes. Anthropic may email participants to share published findings or insights from the research interviews in which they participated.

**What could the published findings contain?** For sessions completed on or after March 23, 2026, Anthropic may publish and share two kinds of material:

- Research summaries that are aggregated or de-identified.
- A participant's own responses in de-identified form, consistent with the choices that the participant made during the session, where applicable.

If you want to know whether your own responses could appear in de-identified form, the choices you made in the session are what to recall.

**What if your session was earlier?** Check the date on which you completed it. Anthropic's Privacy Center covers sessions completed in December 2025 in one article and sessions completed on or after March 23, 2026 in another. The email and publication terms described above come from the second group. For a December 2025 session, the December 2025 article is the one that describes how Anthropic collects and uses your responses.